**Q: Can I use supplier-quote-request with no ERP connection at all?**

Yes, with one significant limit. The Claude for Manufacturing skill runs on an uploaded drawing and pasted quantities with no connector. Without the ERP (NetSuite or Infor M3), however, there is no item-master revision to check the drawing against, so the revision comparison cannot clear. Claude reports it as unverified and treats the RFQ package as blocked until someone confirms the revision.

Two other things change in that mode. Usage volumes are asked for directly, and candidate suppliers come only from the Plant context approved table, listed by ID, with names requested where they are missing.